# Feasibility study: keeping strict tools when an agent changes model or platform

**Situation.** An inventory agent runs on the Claude API and depends on strict tool use, the feature that makes Claude's tool inputs follow a JSON Schema. The team is weighing a move to a Fable or Mythos model and, separately, a move to another platform.

**Why the feature must survive the move.** The agent passes tool arguments to its functions, and reliable agentic systems require guaranteed schema conformance. Agentic workflows are one of the named cases for `strict: true`, so dropping it is not an option for this team.

**Candidate models.** In the Fable family, strict tool use is supported on claude-fable-5, claude-fable-5-1 and claude-fable-5-2. In the Mythos family, it is supported on claude-mythos-preview, claude-mythos-5, claude-mythos-5-1 and claude-mythos-5-2.

**Candidate platforms.** The feature is stable on the Claude API and on every other platform listed for it. On the Amazon side, those are Claude Platform on AWS, Amazon Bedrock and Amazon Bedrock (bedrock-runtime). On Google Cloud, both the Anthropic managed and the Google managed forms of Claude Models on Google Cloud are included. Microsoft Foundry completes the list.

**How the tools are marked.** Each strict tool has a JSON schema in `input_schema` and the flag at the top level of its definition:

```json
{
  "name": "check_stock",
  "description": "Look up stock for a product code",
  "strict": true,
  "input_schema": {
    "type": "object",
    "properties": {"sku": {"type": "string"}},
    "required": ["sku"],
    "additionalProperties": false
  }
}
```

**Finding.** Every candidate model supports strict tool use, and the feature is stable on every candidate platform.